**Glossary: infrastructure terms for agents on Claude Platform, May 2026**

**Self-hosted sandbox.** An option for Claude Managed Agents, available from May 19, 2026, that served as an alternative to running tool execution in Anthropic's infrastructure. It concerns where an agent's tools execute.

**MCP tunnels.** A feature for connecting to MCP servers that sit inside a private network. It appeared on May 19, 2026 with research preview status. It concerns how a private MCP server is reached, which is a different question from where tools execute.

**Output spill.** An automatic behavior that Claude Managed Agents gained on May 19, 2026. When an `agent_toolset` tool or an MCP tool returned more than 100k characters, roughly 25k tokens, the output was written to a file in the sandbox. In place of the whole result, the model got a truncated preview and the file's path, and it could read the complete content from that file. A 150k-character log would cross the threshold, while a 60k-character log would not.

**Claude Platform on AWS.** The Claude API on Anthropic-managed infrastructure accessed through AWS, with AWS billing and IAM authentication, launched on May 11, 2026. On May 29, 2026, three Claude Managed Agents features reached it: webhooks, multiagent orchestration and self-hosted sandboxes. New IAM actions came with them.

**`AnthropicSelfHostedEnvironmentAccess`.** The managed policy that accompanied that May 29, 2026 release on Claude Platform on AWS. The two self-hosted sandbox dates differ by ten days: the feature was released on May 19, and its availability on Claude Platform on AWS followed on May 29.